Two lists, one spelling, two meanings: that is what confuses the developer of a wine-pairing agent. She typed `example.com` into the environment's host list and into the fetch tool's site list, and assumed that both now covered `www.example.com`.

Claude Managed Agents (beta) matches the two lists by different rules. `allowed_domains` belongs to a web tool such as `web_fetch`, and `allowed_hosts` belongs to an environment with `limited` networking.

| List | Entry | Covers | Leaves out |
| --- | --- | --- | --- |
| `allowed_domains` | `example.com` | The domain and all its subdomains | Other domains |
| `allowed_hosts` | `example.com` | That exact host | `www.example.com` |
| `allowed_hosts` | `*.example.com` | Every subdomain | `example.com` |

Her tool entry does accept `www.example.com`, but her environment entry does not. Since `allowed_hosts` also limits the web tools in a `limited` environment, she has to add `www.example.com` there as its own entry.